`allowed_callers` is an optional array field in the Claude Messages API, found on the custom `Tool` object and on `WebFetchTool20250910`, the 20250910 version of the web fetch tool. Its items are drawn from four string values: `"direct"`, `"code_execution_20250825"`, `"code_execution_20260120"` and `"code_execution_20260521"`. This fragment uses two of them.

```json
"allowed_callers": ["direct", "code_execution_20260120"]
```